Deciding between the `ant` CLI and an Anthropic SDK is a question of placement, because the two call the same Claude API and the split does not concern capability. Calls that define and configure static resources like agents live in the repo, CI and terminal. Calls that drive sessions and events live in application code. The short form of this guidance is "CLI for the control plane, SDK for the data plane".